`chatSessionRetentionDays` and `coworkSessionRetentionDays`, when both were set, gained a further effect in Claude Desktop v6.28899.2 (2026-11-19). In third-party (3P) deployments, the app could also delete folders left by chats and Cowork tasks of which it had no record, for example when the app had stopped in a task's first seconds. Such a folder was deleted once it had gone unchanged for the longer of the two periods.